The organization link for Claude in Microsoft Foundry is set up through your Anthropic account team. It applies to deployments hosted on Anthropic and must exist before you use user profiles, whose IDs attribute requests to end customers. What gets linked is the organization that holds your Foundry resource. Send the team two values: that resource's Azure tenant ID and the ID of the organization that creates your user profiles. After sending them, wait for the team to confirm the link.